**Giving Claude labeled neighbors before it classifies**

A basic classifier prompt shows Claude only the category definitions and the ticket. The Claude Cookbook's "Classification with Claude" guide improves on that by adding already-labeled tickets that are close in meaning, an approach called retrieval-augmented generation (RAG). For each incoming ticket `X`, a vector database of training tickets supplies the five nearest matches:

```python
rag = vectordb.search(X, 5)
```

Those matches are turned into XML few-shot examples, pairing each text with its label, and placed in the prompt that goes to Claude Haiku 5.5 (`claude-haiku-5-5`). The Python function that retrieves, formats and injects them is named `rag_classify`.